**Server or widget: where each job belongs in an MCP app**

An MCP app pairs a server-side tool with a widget, a piece of HTML rendered in an iframe in the chat. The widget-templates reference of the `build-mcp-app` skill, in the mcp-server-dev plugin of anthropics/claude-plugins-official, divides the work between the two.

| Job | Where it happens | How |
|---|---|---|
| Linking a tool to its widget | Server | The chart template calls `registerAppTool(server, name, config, handler)`. The config holds `description`, `inputSchema` and `_meta: { ui: { resourceUri: "ui://widgets/chart.html" } }`. |
| Giving Claude text for a chart or preview | Server | The tool returns a text summary alongside the widget, letting Claude continue reasoning while the user views the visual. |
| Fetching thumbnails | Server | The tool handler fetches them and embeds them in the JSON payload as `data:` URLs. |
| Picking a layout | Widget | JavaScript checks `items.length === 1` for a detail/PDP layout and uses the carousel for larger counts. |
| Arranging several items | Widget | A flex `.rail` with `overflow-x: auto` holds fixed-width cards. `scrollbar-width: none` and `::-webkit-scrollbar { display: none; }` hide the scrollbar. |
| Reporting user activity | Widget | `updateModelContext` carries cart and selection changes. `sendMessage` is kept for terminal actions such as "checkout" or "done". |

Image fetching lands on the server because the iframe's Content Security Policy (CSP) blocks remote `img-src`. The widget renders from the embedded URLs, with `referrerpolicy="no-referrer"` added as a fallback. The layout fork stays in the widget so that the tool schema remains flat whether product picks or search results come back as one item or many. Using `updateModelContext` for in-progress state informs Claude without spamming the chat.